# Decision guide: should this Claude Code job run in the cloud or on your machine?

Claude Code has three features for scheduling work, and the first thing that separates them is where the work runs.

**On your own machine:** Desktop scheduled tasks and the `/loop` command.

**In the cloud:** cloud scheduled tasks, which are saved bundles of a prompt, repositories, and connectors. They are in research preview on Pro, Max, Ultra, Team, and Enterprise plans, so their behavior and limits may change.

## Question 1: Must the job continue while your laptop is closed?

If it must, pick a cloud scheduled task. It executes on infrastructure that Anthropic manages, or on your organization's self-hosted environment when it is routed there, so the state of your laptop doesn't matter. Desktop scheduled tasks and `/loop` schedule the work locally.

## Question 2: Is the job a good fit for running alone?

Cloud scheduled tasks suit work with three properties. It is unattended, it is repeatable, and it is tied to a clear outcome.

## Two jobs that pass both questions

*Backlog maintenance.* A schedule trigger fires every weeknight in your repository, with the issue tracker added as a connector. The task reads the issues opened since its last run, labels them, and assigns owners according to the area of code each issue references. A summary goes to Slack, and the team begins the day with a groomed queue.

*Docs drift.* Once a week, a schedule trigger starts a task that scans the PRs merged since the previous run. It flags documentation that refers to changed APIs and opens update PRs against the docs repository, which an editor then reviews.

Both jobs recur on a fixed cadence and end in something a person can check: a Slack summary in the first case, a set of pull requests in the second.